A newsroom developer wants better headline suggestions from a Claude-based tool and assumes that each tuning chore deserves its own worker: one to edit the prompt, one to record the edit, one to build the report.

`/claude-api hillclimb`, which iterates on an app against a fixed eval, keeps those quick chores in the main session. A round goes like this:

1. Apply the change and write `vN/change.*` in the main session.
2. Launch the eval runner as one background `Bash` call.
3. When it exits, verify the results on disk.
4. Regenerate `report.html` with the report builder, in its full or lite form.
5. Report the score and the path, then pick the next change.

The analyzer is the only subagent that the loop uses, and it can be spawned when useful while the eval is running. The eval runner itself is never wrapped in a subagent.